Every test case for Deshawn's infrastructure plugin passed, but the pipeline step failed anyway. He looked through the runs that used his plugin and found nothing wrong with any of them.

The explanation lies in how Claude Code's `claude plugin eval` counts API failures. By default each case also runs without the plugin, as the no-plugin baseline. The stderr warning "ended on an API error and scored 0 without grading" includes those baseline runs in its count. Baseline scores never decide whether a case passes, but a run that ends on an API error makes the command exit non-zero. All cases can therefore pass while the command still fails.

Deshawn should look at the baseline runs. Under `--json`, their errors are at `cases[].arms.without[].error`. Once he resolves the reported cause, such as a rate limit, he runs the suite again.